A progress display that reads "grading attempt 2" needs both a trigger and a number. For outcomes in Claude Managed Agents (beta), where a grader scores each round of the agent's work against a rubric, the number is zero-based, so attempt 2 arrives as `iteration` 1, next to the `outcome_id`. The trigger, emitted as the grader begins scoring, is `span.outcome_evaluation_start`.

```python
# Python, with the event as a dict
if event["type"] == "span.outcome_evaluation_start":
    print(event["outcome_id"], "grading attempt", event["iteration"] + 1)
```